**Choosing by how closely the UI ties to the conversation**

The deciding question for a developer is whether the interface benefits from being part of an LLM-based chat. It benefits if it should stay beside the discussion, exchange data with server tools in both directions, use capabilities of the host application, or be contained in a sandbox. If none of that helps, an ordinary web app shared by link may be the simpler path. If close integration with the conversation is what matters, the much stronger choice is an MCP App, the Model Context Protocol's in-chat HTML interface.